**Data handling step of the developer portal**

Data handling is step seven of the Claude Connectors Directory developer portal at claude.ai/directory/manage. It asks which of three cases describes the connector's underlying API: the submitter's own, proxied from a partner with permission, or a third party's that the submitter doesn't control. It also asks whether the connector handles personal health data or sponsored content.